Sorting vendor references into a comparison spreadsheet, a consultant needs the basic profile of each company: industry, size, region, which product it uses and which partner is involved. For Coinbase, the cryptocurrency exchange, Anthropic's customer case study supplies all five fields. The industry is financial services. The company size is listed as medium. The location is North America. The product is the Claude Platform, and the partner named is Google. These labels are Anthropic's own classification in its case study, titled "Coinbase enhances customer support and operational efficiency with Claude," so the consultant should attribute the row to Anthropic's listing.